**Our classifier needs no reasoning at all. We're moving it to Claude Sonnet 5.6, and I plan to just disable thinking there. Fine?**

That plan won't work. Claude Sonnet 5.6 (`claude-sonnet-5-6`) always uses adaptive thinking, the mode in which Claude determines when and how much to think, and the Claude API gives you no way to turn it off. Eight other models share this rule:

- Claude Fable 5.2 (`claude-fable-5-2`), Claude Fable 5.1 (`claude-fable-5-1`) and Claude Fable 5 (`claude-fable-5`)
- Claude Mythos 5.2 (`claude-mythos-5-2`), Claude Mythos 5.1 (`claude-mythos-5-1`) and Claude Mythos 5 (`claude-mythos-5`)
- Claude Opus 5.6 (`claude-opus-5-6`) and Claude Opus 5.5 (`claude-opus-5-5`)

You can still steer the depth. Setting `output_config: {"effort": "low"}` selects the level with the least thinking, and Claude can skip thinking for a request that doesn't need it.